A value starting with `clid_` appears on the **Overview** tab of a newly created app integration in the Claude Console. It is the integration's client ID, and passing it into the app is the last step of setting up App Attest for an iOS or macOS app that calls the Claude API. In Swift, with the beta Claude for Foundation Models package, the developer passes the copied ID to `.appAttest(clientID:)`.